**What should I search for in the Claude Code debug log to know my CA bundle and client certificate loaded?**

After starting Claude Code with `claude --debug`, open the log at `~/.claude/debug/<session-id>.txt`. A file that loaded leaves a confirmation line like one of these:

```text
CA certs: Appended extra certificates from NODE_EXTRA_CA_CERTS (/etc/ssl/certs/corp-ca.pem)
mTLS: Loaded client certificate from CLAUDE_CODE_CLIENT_CERT
mTLS: Loaded client key from CLAUDE_CODE_CLIENT_KEY
```

The first line covers your custom Certificate Authority (CA) file, with its path in parentheses. The other two cover the client certificate and private key used for mutual TLS (mTLS) authentication.

When Claude Code can't read one of these files, the confirmation is replaced by a line containing `Failed to read` or `Failed to load`, along with the reason. Search for those two phrases to find the cause.